**Is there a switch that makes Claude Haiku 5.5 tolerate our edited history so I can close this ticket?**

A switch exists, but it won't resolve the cause. Claude Haiku 5.5 has preserved thinking, which ties each `thinking` block to the conversation that produced it. When a replayed block no longer matches and the Claude API enforces the check, you get a 400 by default. `drop_block` is the alternative, and it applies only if you opt in. With it the error goes away, while your harness keeps making the same edit. The reasoning after the edit point is silently lost, and Claude Haiku 5.5 re-creates what it can no longer read, which can raise output tokens. To close the ticket properly, find the edit and remove it or make it append-only.